A freelance developer maintains a small booking app for a chain of yoga studios. Its code and prompts were written for Opus 4.1, and the client has asked her to move the app to Opus 4.5. She wonders whether a ready-made tool exists for this kind of upgrade, one that covers the prompts as well as the code.

The Claude marketplace lists a plugin for this job, called Claude Opus 4.5 Migration, and marks it as Anthropic verified. It migrates both code and prompts to Opus 4.5. Its starting points are Sonnet 4.x and Opus 4.1, so her Opus 4.1 app falls within its scope, as would a project built on a Sonnet 4.x model. She can find the plugin at https://claude.com/marketplace/plugins/claude-opus-4-5-migration.